**Which files a custom eval page may open or link**

No symlink, no `..`, no absolute path and no URL: a script that builds an extra HTML page for a `claude-api` skill eval or hillclimb refuses all four when the location comes out of the data. What passes is a regular file resolving within the flow directory (where the flow's run data lives), or, on a page for reviewing eval inputs, within the inputs' own directory. The check applies to reading, inlining and linking, and to any data-derived path, including an id or a `ref`.